To test whether a Claude model can answer prepared questions using only an MCP server's tools, a developer passes an XML file of questions and answers to a command-line harness. That path is the single positional argument, named `eval_file`. Nine optional flags sit beside it (`-h`, `-t`, `-m`, `-c`, `-a`, `-e`, `-u`, `-H`, `-o`), covering help, transport, model, server connection and report output. The harness is `scripts/evaluation.py`, part of the mcp-builder skill in the anthropics/skills repository that Anthropic publishes on GitHub.

```bash
python scripts/evaluation.py \
  -t http \
  -u https://example.com/mcp \
  -H "Authorization: Bearer token123" \
  evaluation.xml
```